When an already listed MCP server or plugin for Claude materially changes what it does, how its tools or capabilities are described, how it handles data, or which endpoints it connects to, the developer has to tell Anthropic, which may review the software again. Upkeep is also expected: the software stays maintained and problems get addressed within a reasonable time. Accepting the Software Directory Terms and following Anthropic's applicable published design guidelines are further conditions. The Anthropic Software Directory Policy sets out these obligations among its developer requirements.